Email, calendar and chat are three connector categories in Anthropic's sales plugin, each with a placeholder that is the category's shared name across plugins. For email (`~~email`), the included servers are Gmail and Microsoft 365 (Outlook). Calendar (`~~calendar`) has Google Calendar, Calendly and Microsoft 365 (Outlook). Chat (`~~chat`) has Slack and Microsoft 365 (Teams). The Microsoft 365 connector needs setup at the organization level.